Getting a fully-featured dashboard from a current Claude model, such as Claude Haiku 4.5 or a Claude 4.6 or later model, starts with saying so in the prompt:

```text
Create an analytics dashboard. Include as many relevant features and interactions as possible. Go beyond the basics to create a fully-featured implementation.
```

The bare request "Create an analytics dashboard" works less well because it leaves the extra ambition to be inferred. Requesting beyond-the-minimum work outright is part of Anthropic's prompting principle "Be clear and direct".